For domain knowledge on macro-rates analysis, the LSEG Financial Analytics Plugin's dashboard command refers to a separate skill. The `/macro-rates` command, which builds a dashboard of economic indicators, yield curves, real rates and swap spreads from LSEG tools, contains the line "See the **macro-rates-monitor** skill for domain knowledge on macro-rates analysis." The skill that supports the command is therefore macro-rates-monitor.